**Q: I heard the ElevenLabs plugin for Claude has knowledge base tools, including bulk ones. Is that true?**

It is true. The plugin, which connects Claude to your ElevenLabs workspace for work on ElevenAgents voice and chat agents, lists six knowledge base tools in the Claude marketplace:

```
agents_create_kb_folder
agents_create_kb_text
agents_create_kb_url
agents_delete_kb_document
agents_bulk_move_knowledge_base
agents_bulk_delete_knowledge_base
```

Four of the names use the short form `kb`, while the two bulk tools spell out `knowledge_base`. By their names, three tools are create actions (folder, text and URL), one deletes a document, and the two bulk tools cover moving and deleting: `agents_bulk_move_knowledge_base` and `agents_bulk_delete_knowledge_base`.